Tomasz, the Primary Owner of a freight broker's Enterprise organization, sees that the switch for using Claude during Claude Academy courses shows as off. Nobody has ever touched it, so he assumes it will stay that way.

It won't. The switch is Claude in Academy, a setting on Team and Enterprise plans, and starting December 10, 2026 it turns on by default for organizations that haven't chosen a setting, even if it shows as off before then. A choice that an Owner or Primary Owner has already made, on or off, stays. To keep it off, Tomasz clicks the toggle and chooses "Keep disabled" before that date.

Organizations using customer-managed encryption keys (CMEK) and K-12 organizations with FERPA protections are exceptions: they stay off until an Owner or Primary Owner turns it on. Organizations with a HIPAA-ready configuration or their own cloud provider can't use it.